Claude Cowork's plugin and skills architecture was, in the view of Zapier's Head of Product Marketing Joe Stych, maturing from "connect one app" to "install a workflow." By a workflow he meant a bundle of config, skills and actions. Stych gave this assessment in Anthropic's customer Q&A and added that the direction aligned well with how Zapier, whose business is building integrations, thinks about integrations.